`end_turn` is ambiguous as a Claude Managed Agents (beta) `stop_reason`. A turn that runs to completion carries it, and so does a turn halted by a `user.interrupt` event, since the platform defines no stop reason specific to interruption. A drain loop, meaning code that reads a session's events until the turn ends, cannot separate the two cases from this field. The client has to remember whether it sent the interrupt.